# Worked example: turning survey files into a slide deck with Claude Managed Agents

A product team has three survey exports and a GitHub repository of chart scripts. They want a hosted agent to produce a deck from them. The choices go as follows.

**Inputs.** The exports are uploaded through the Files API, and each one is attached as a resource of the shape `{type: "file", file_id, mount_path}`. Files seeded this way are read-only, so the agent cannot clean the exports in place. The chart scripts arrive as a `github_repository` resource, which takes the repository URL and, optionally, `mount_path` and `checkout`. Its token waits until session setup.

**Output format.** Slides call for the prebuilt `pptx` skill. Its siblings `xlsx`, `docx` and `pdf` stay out because the job makes none of those artifacts. The team's own skill for house style is added by `skill_id`. Two skills is far below the ceiling of 500 per session, a figure that covers prebuilt and custom skills combined.

**Web access.** Everything the agent needs is on disk, so both web tools are disabled by name:

```yaml
type: agent_toolset_20260401
configs:
  - {name: web_fetch, enabled: false}
  - {name: web_search, enabled: false}
```

Leaving out `configs` would have enabled them, since the bare toolset turns on every tool it contains. The environment is no dependable substitute for these two lines. Among its `networking` choices, `limited` alone restricts the web tools, and it confines them to the hosts in `allowed_hosts`.

**Model.** The team takes the recommended default, `claude-opus-5-6`. The alternative, `claude-fable-5-2` (Claude Fable 5.2), is meant for the hardest long-horizon work, and a deck built from three files does not fall in that class.